Renée administers Claude for a consulting firm that keeps its plugin catalog on claude.ai. She restricts which catalogs Claude Code accepts and isn't sure how to list this one.

Claude Code's managed allowlist, `strictKnownMarketplaces`, and its blocklist, `blockedMarketplaces`, match a marketplace hosted on claude.ai by its host. Renée adds a `hostPattern` entry, a regular expression tested against the host, that matches `claude.ai`:

```json
{
  "strictKnownMarketplaces": [
    { "source": "hostPattern", "hostPattern": "^claude\\.ai$" }
  ]
}
```

This requires Claude Code v2.1.273 or later. On the allowlist, the entry admits her organization's claude.ai marketplaces and the claude.ai default marketplaces. It doesn't admit a marketplace made of a member's own claude.ai uploads, or one whose scope claude.ai didn't state. To block claude.ai marketplaces instead, she would put the entry in `blockedMarketplaces`.